# Pre-launch checklist for running Claude Sonnet 5.6 on cloud platforms

Work through the group that matches each deployment before sending traffic to Claude Sonnet 5.6.

## Claude API, Claude Platform on AWS, Claude Models on Google Cloud

- [ ] The configuration holds `claude-sonnet-5-6`. The Anthropic managed and Google managed offerings on Google Cloud share this string.
- [ ] Nothing appends a date or looks up an alias. The ID is fixed and has neither.

## Microsoft Foundry

- [ ] Requests name `claude-sonnet-5-6` here too.
- [ ] The model is deployed with **Custom settings**.
- [ ] The hosting option was picked deliberately, since it decides where prompts are processed.
- [ ] If the default, **Hosted on Azure**, is kept, someone has confirmed that the Azure subscription can use it and that the application's features work there. That option lacks some features, and not every subscription has access to it.

## Amazon Bedrock

- [ ] The ID is `global.anthropic.claude-sonnet-5-6`, sent to the `bedrock-runtime` endpoint, which serves the `InvokeModel` and `Converse` APIs.
- [ ] Callers of `bedrock-mantle` have read its supported models. When Claude Sonnet 5.6 is absent, they call `bedrock-runtime` instead.
- [ ] Support for each feature in use, token counting for example, was verified before the endpoint changed.
- [ ] Worldwide routing is understood: the `global` prefix permits AWS to route requests anywhere in the world.
- [ ] Any deployment that keeps requests in one geography uses that geography's prefix, and the prefix was checked against those Claude Sonnet 5.6 takes, because the model might not take it.